Moving a Claude API telemetry destination to another host or port drops all of the request headers registered on it. A request that makes this move should therefore carry the new endpoint's `headers` along with the new address. Editing just the path portion of the address leaves the registered headers in place. The address is the base URL of the destination's OTLP/HTTP endpoint, limited to 2048 characters and subject to the create-time rules, and it is set through the `endpoint_url` parameter of Update a Telemetry Destination.